A software engineer is interviewing at AIG and has grown used to working with an AI coding assistant. Before the final round, he tries to learn whether the insurer's developers have one and how it would be provided.

Anthropic's AIG case study, "Reinventing commercial underwriting," addresses this as a plan under exploration, not a completed rollout. According to the study, AIG was exploring providing its software engineers with access to Claude Code. The deployment would go through Claude Enterprise, together with the governance controls that a regulated insurer requires. This sat alongside AIG's other work with Claude, namely Underwriting by AIG Assist and the early pilots of Claims by AIG Assist. Because the case study says only that AIG was exploring the idea, the engineer's best move is to ask his interviewers where that exploration now stands.